After adding a `CacheControl` marker to a Claude API request, a Go developer still needs evidence that the prompt cache is being used. That evidence comes back with the response, in its usage data. The Claude Go SDK reports cache creation in `resp.Usage.CacheCreationInputTokens` and cache reads in `resp.Usage.CacheReadInputTokens`, and checking this pair is how hits are verified.

```go
fmt.Println("cache creation / read tokens:",
    resp.Usage.CacheCreationInputTokens,
    resp.Usage.CacheReadInputTokens)
```